OAuth sign-in for an MCP server behind a Claude Enterprise MCP tunnel is done member by member. Every member signs in to the MCP server individually. The reason is a limit of tunnels: auto-connect with Enterprise Managed Auth doesn't work through one, so it can't replace the individual sign-in for a tunneled server.